**Building a timeline from the Activity Feed: which attestation events around a comment refusal show up?**

Expect the clear but not the refusal. When the Security posture page in claude.ai refuses a save because a comment is hidden from your organization or couldn't be loaded, the Activity Feed records no activity for that attempt. A gap in the feed therefore doesn't prove that nobody tried to save.

Clearing an attestation is different, because the Activity Feed does record it. That record has a limit: the activity does not indicate that the clear deleted a comment. Your timeline can show that an attestation was cleared, but that activity won't tell you whether a comment went with it.